A duplicate agent is what results from running `npm run setup` a second time in the Chat SDK × Claude Managed Agents quickstart (anthropics/claude-quickstarts), since that command is meant for one-time provisioning. Changes to the research analyst's name, model or system prompt are instead published with `npm run update-agent`, which gives the existing agent a new version. All three of those properties, the whole of the agent's identity, are edited in one file: `setup/agent-config.ts`.